**The same mistake, twice**

Claude keeps addressing budget questions to a finance partner who left Jamal's facilities team. Jamal corrects it in the Slack thread each time, and the old name comes back in the next request.

Claude Tag keeps memory for each channel, and the place to begin is seeing what is stored. Jamal asks in the channel:

```text
@Claude what do you remember about this channel?
```

Claude lists everything it has saved to memory. If an entry is wrong or stale, Jamal tells Claude to update or forget it, which anyone in the channel can do.

After a correction, he should have Claude record the fix. Saying "Update your memory for this channel so this doesn't happen again" turns a one-time fix into a standing one.